**Who set up this recurring job?**

Devon, an engineering director and an Owner of his Claude organization, finds a scheduled job in Claude Tag that nobody on his team claims. To learn who made it, he opens the **Activity** page in admin settings, goes to the **Scheduled work** tab, opens the routine's **⋮** menu and chooses **View details**. The dialog shows **Created by**, the member who set the routine up.

His next question is who asked Claude for one particular change last week, and the tab can't answer that. Claude Tag keeps no per-action log of every task and who requested it. A single action is traced through its attribution instead. For example, a commit or pull request authored by the Claude GitHub App links back to the Slack thread it came from, and Devon can read that thread if he is in the channel.